**Where Claude's shell commands run in Claude Desktop for Claude for Government**

When Claude issues a shell command during an agentic task on a Windows device, the command executes in a dedicated virtual machine that Claude Desktop manages locally. Two features rely on that one virtual machine: Advanced file analysis in Chat, and Cowork, the app's agentic workspace. No installation step is asked of the people using these features, but administrators preparing a Claude for Government fleet need to confirm that every device can start the virtual machine.